**Kiosk-style Zoom join app in React Native. Recommended pattern?**

The partner-built Zoom plugin in Anthropic's knowledge-work-plugins repository describes this in its React Native Meeting SDK reference as the kiosk-style controlled join flow. It has three parts. First, the app runs in a constrained device mode. Second, the meeting controls are reduced through meeting flags and settings. Third, the app enforces a deterministic init -> join -> cleanup sequence on each session, meaning that initialization, joining and cleanup happen in that fixed order every time rather than only on the first session.